**Memo: what to plan for before we lock manual Claude Tag changes**

To: workspace administrators
Subject: adopting Claude Tag read-only mode

Our scripts already configure Claude Tag through the Claude Tag API. We can use that API because we are a Claude Enterprise organization, the only kind it is offered to. It is still in beta, and our calls use the beta header `experimental-claude-tag-2026-10-21`.

**Proposal.** Turn on read-only mode, the organization setting under which claude.ai and Slack refuse most manual changes to Claude Tag. It is intended for organizations that want setting changes routed through their pipeline (the scripts or Terraform configuration calling the API), or that see hand edits reverse the pipeline's work. Both describe us.

**First limit: access can still grow.** Claude Tag Bundles give Claude access to resources like repositories, and the mode permits some Bundle changes. A person could therefore widen Claude's access while the mode is on. We will extend the pipeline so that it compares every Bundle's repositories, plugins, credentials, and domains with the values it set. That will catch some of these changes, though we shouldn't count on it for all of them.

**Second limit: a few changes have no automated route.** Certain actions are refused for people and also lack an API endpoint. Disconnecting a Slack workspace is one. To perform such an action, an organization owner has to turn read-only mode off, and from then on the mode blocks nothing until an owner re-enables it. We will schedule these actions in advance, keep the gap short, and name the owner responsible for turning the mode back on.